Owner, Editor, administrator-level roles or policies, and IAM management rights are all off limits for one identity in a self-hosted Agent Proxy deployment for Claude Code. Its read access to secrets should stop at the ones the proxy itself reads, and the secrets file entry that uses it should list no secret stores or other risky hosts. The reason is that sessions can, by default, make any call it is permitted on the entry's hosts. The identity these rules govern is the proxy's own AWS or Google Cloud identity.